**I mark a sandbox command as passed whenever `stdout` has text in it. Good enough?**

Use `return_code` instead. Each Bash command run by Claude's code execution tool produces a `bash_code_execution_result`, and its `return_code` is the success signal: 0 for success, any non-zero value for failure. The two text fields supply the detail. `stdout` holds the output of successful execution, and `stderr` holds error messages when execution fails.

This result, for instance, is a success:

```json
{
  "type": "bash_code_execution_result",
  "stdout": "42\n",
  "stderr": "",
  "return_code": 0,
  "content": []
}
```

The object sits in the `content` field of a `bash_code_execution_tool_result` block. When `return_code` is non-zero, read `stderr` for the reason.